**Q: A colleague told me our Zoom webhook handler should acknowledge the request right away and do the real work afterwards. Is that really the recommended design?**

Your colleague is right. The webhooks preflight runbook in the Zoom plugin, part of Anthropic's knowledge-work-plugins repository, recommends a processing pattern with three parts: respond with HTTP 200 quickly, process business logic asynchronously, and make handlers idempotent for retries. Idempotent here means the handler is safe to re-run when the same event arrives again. The first and third parts connect to a symptom in the runbook's decision tree, which traces duplicate events to either delayed responses or a lack of idempotency.